**The "Inventory" tab**

The "Inventory" tab, found in Claude's Organization settings > Plugins & skills on Team and Enterprise plans, lists every skill and plugin that the organization governs, including those users made for themselves. Each row gives the item's source, version, capabilities and audience, along with how many people used it in the last 30 days. User-created skills and plugins are treated differently in one respect: the tab displays their metadata and sharing status but does not display their files.